**New to Managed Agents. When a session ends, does its transcript disappear? Is any setup covered by ZDR?**

The transcript stays until you delete it, because sessions in Claude Managed Agents are stateful resources. Managed Agents (`/v1/agents`, `/v1/sessions`, `/v1/environments`) is not eligible for zero data retention (ZDR), with one exception: self-hosted Managed Agents under Legacy ZDR. It is not eligible for HIPAA readiness, and these rules apply to all of its sub-features.

One more limit concerns where sessions can run. Under Enterprise Frontier Safeguards (EFS ZDR, the beta arrangement), or with Anthropic Human Review turned off, Anthropic's Managed Agents service runs sessions only in some workspaces.